**Editor's corrections to a team wiki entry on the Claude advisor tool**

A draft wiki entry describes Claude Platform's advisor tool, the beta feature in which a lower-cost executor model gets strategic guidance from a higher-intelligence advisor model mid-generation. The draft targets the Messages API on Claude Models on Google Cloud (Anthropic managed). Four of its sentences need fixing.

**Draft:** "Google Cloud lists only the 5-series Sonnet models for the advisor tool."
**Correction:** The count is four. Claude Sonnet 4.6 is listed next to Claude Sonnet 5, Claude Sonnet 5.5 and Claude Sonnet 5.6, all for the Messages API in beta.

**Draft:** "No Haiku model is supported on Google Cloud."
**Correction:** Two are listed for the advisor tool there: Claude Haiku 5.5 and Claude Haiku 4.5.

**Draft:** "Advisor output is kept on the server so that we can fetch it later."
**Correction:** The advisor model's output is delivered within the API response. After the response, nothing is stored server-side.

**Draft:** "The advisor tool is eligible for zero data retention, which makes it HIPAA eligible."
**Correction:** The first half lacks a condition and the second half is false. Zero data retention eligibility comes with restrictions on Covered Models, which are models such as Claude Opus 5.6 that require 30-day data retention unless the organization qualifies to use them with zero data retention. That requirement applies to a Covered Model in the advisor role as well, and a request fails when the organization or workspace does not satisfy it. HIPAA is a separate status, and for the advisor tool it is "Not eligible." Any workload that depends on HIPAA eligibility will not obtain it from this tool, and zero data retention eligibility does not alter that outcome.